**`builtinToolPolicy` when a command gets no verdict**

`builtinToolPolicy` decides what happens to a shell command that the inference provider's review leaves without a verdict. This applies to Manual mode sessions in the Claude tab of Claude Desktop 19.39161.1 or later on 3P with Microsoft Foundry. Under the default, the command runs. Claude can still refuse it if the request's content prevented the review, for example because the request was too long. When `Bash` is set to `"ask"` in the policy, Claude asks the user first.